A hotel's pricing agent rebuilds its tool list each turn. The pause entry goes in when the slow occupancy forecast starts and comes out when the forecast ends.

Both halves of that toggle cause trouble with async tools on the Claude API, which need a model that supports them. A running result is a `tool_result` with `"status": "running"`, and a late result is a later `tool_result` for the same call. Any request whose `messages` contain either one must have the wait tool's entry, even after every call has ended. So it can't be removed while the forecast's results are in the history.

Adding the entry midway changes `tools`, which affects prompt caching and preserved thinking. The fix is to include it on the first request and on every later request that sends `tools`:

```json
{ "type": "wait_20261101", "name": "wait", "max_wait_seconds": 600 }
```